**I've built a few skills, a hook, and an MCP server config for Claude Code. Can these ship as one thing? And what if my skill has the same name as one in somebody else's package?**

Package them as a plugin. A Claude Code plugin gathers skills, hooks, subagents and MCP servers into one unit that installs together. Name collisions between plugins are handled with namespacing: a skill that comes from a plugin is named in the form `plugin-name:skill-name`. As an illustration, a `deploy` skill in a plugin you call `release-tools` would be `release-tools:deploy`, while another plugin's `deploy` skill would carry that plugin's own prefix. This is what lets several plugins coexist. For getting the plugin to other teams, distribute it through a plugin marketplace.